**Q: We have a fairly large codebase on the 0.x `anthropic` Python package, and I already use Claude Code every day. Can it handle the v1 upgrade, or do I need to go through every change by hand?**

Claude Code can make the edits, and for its users that is the fastest route from `0.x` to v1 of the Anthropic Python SDK. Run this command in your project:

```
/claude-api upgrade python
```

Let Claude Code apply the changes, then review the diff it produces. The package itself is upgraded with `pip install --upgrade "anthropic>=1,<2"`. For a second check, run `pyright` or `mypy` after upgrading, since a type checker flags almost all of the v1 breaking changes as errors.